# Glossary: names that appear when Java code talks to Claude

**Anthropic Java SDK.** The library through which Java applications reach the Claude API.

**`com.anthropic:anthropic-java`.** The coordinates of the core library, where `com.anthropic` is the group ID and `anthropic-java` is the artifact ID. A Gradle build pulls in version 3.27.0 with one line:

```kotlin
implementation("com.anthropic:anthropic-java:3.27.0")
```

Maven builds put the same three values in the `<groupId>`, `<artifactId>` and `<version>` elements of a `<dependency>`.

**`AnthropicClient`.** The type that application code gives to its client variable. Its package is `com.anthropic.client`.

**`AnthropicOkHttpClient`.** The class that produces an `AnthropicClient`. It sits in `com.anthropic.client.okhttp` and ships inside `anthropic-java`. The two names usually share a line:

```java
AnthropicClient client = AnthropicOkHttpClient.fromEnv();
```

**Add-on artifact.** A library published separately from the core SDK. Cloud platform integrations are delivered this way, with one artifact for each platform, so `anthropic-java` alone does not include them. An add-on is declared next to `anthropic-java`, never in place of it, and both carry the same version number.

**`fromEnv()`.** The method that configures a client from Java system properties or environment variables.

**Workload Identity Federation.** One of the authentication options for the Claude API besides a plain API key. The Java SDK's `fromEnv()` can find a credential that comes from it, so the application doesn't have to pass one itself. A client that has no credential at all gets a 401 error from the API.